When building a host application for the Model Context Protocol (MCP) that needs a list of servers, connect it to another MCP registry, a downstream marketplace for example, whose REST API follows the official OpenAPI spec. Pointing the host straight at the central service is not the intended design. The spec comes from the official MCP Registry, which is currently in preview and is aimed primarily at downstream aggregators.